**Briefing: local tools in Claude Code cloud sessions**

*The announcement.* Anthropic's Claude changelog published an entry on November 30, 2026, titled "Local tools are now available in Claude Code cloud sessions." The entry carried a Beta label and described the feature as a research preview.

*What changed.* A Claude Code cloud session can now reach the user's own computer in two ways: it can work with files there, and it can run commands there. Anthropic's term for these actions is "local tool calls."

*The condition.* This access depends on the Claude desktop app. The app has to be open and connected on the computer where the files are handled and the commands run, and the capability holds only while that is the case.

*Who is covered.* The research preview of local tool calls is offered on three plans, Pro, Max, and Ultra, and on two operating systems, macOS and Linux. A Max subscriber working on a Linux machine meets both requirements, as does a Pro subscriber on macOS.

*How the changelog files it.* Three classification fields accompany the November 30, 2026 entry:

| Field | Value |
|---|---|
| Surface | Desktop |
| Department | Engineering |
| Account type | Individual |

Although the feature extends cloud sessions, the surface listed for it is Desktop, and the desktop app is the piece that must stay open and connected for it to work.